**New to this: how does `/code-review` get at my pull request on GitHub in the first place?**

Through `gh`, the GitHub CLI (command-line tool). Anthropic's Code Review Plugin uses it for four jobs: viewing pull request details and diffs, fetching repository data, reading git blame and history, and posting review comments. The tool therefore handles both the reading and the writing side of the GitHub integration. The plugin's requirements include having `gh` installed and authenticated, and you authenticate with:

```bash
gh auth login
```